Adobe for Creativity, a Claude marketplace plugin that brings together Adobe Creative Cloud tools, can be used to "Quick Cut" videos. Its listing labels the use "Quick Cut your videos" and illustrates it with the prompt "Create a 30-second highlight reel from this video." The example takes one existing video as its input and asks for a short reel as the result.